**How to Set Up the Atlassian Teamwork Graph CLI Plugin for Claude Code**

Atlassian Teamwork Graph CLI is a Claude marketplace plugin that links Claude Code to Jira, Confluence, Bitbucket, and other work tools. Getting it running takes four steps.

**1. Check where you run Claude Code.** The plugin is meant for Claude Code in the terminal or desktop. If you use Claude Code in the browser, its listing directs you to install the Atlassian Rovo MCP plugin instead, and the remaining steps do not apply to you.

**2. Install the plugin.** The plugin itself bundles no binary. It installs a lightweight command-line interface (CLI), and that CLI handles authentication through OAuth.

**3. Connect your Atlassian account.** Once installation is done, run the setup command:

```
/twg-setup
```

This command connects the plugin and authenticates you with your Atlassian account.

**4. Try a prompt.** Requests are written in ordinary language. The listing suggests five to start with, where PR means pull request:

- "Draft a Jira issue from this PR and link it to the epic"
- "What are my open Jira issues?"
- "Summarize the work I did this week"
- "Find the Confluence page related to this feature"
- "Create a Bitbucket PR for my current branch"

Three of these look information up or summarize it, while the first and last ask the agent to produce something in Jira or Bitbucket.